The `artifactsDesignSystemsEnabled` key in Claude Desktop on third-party (3P) leaves design systems on for as long as it is unset. Design systems, the brand and style templates that Claude follows in Design and Slides, go off only when an administrator gives the key the explicit value `false`. Claude Desktop 19.9903.0 is the earliest version that supports the key.

```json
{ "artifactsDesignSystemsEnabled": false }
```